**I set `CLAUDE_CODE_DISABLE_EXPERIMENTAL_BETAS=1`, yet my gateway still sees `anthropic-beta` headers from Claude Code. I thought it removed them all?**

It removes only pre-release ones. What stays includes:

- Beta values for extended context, interleaved thinking and effort, which cloud providers also accept
- The top-level `output_config.effort` field
- The adaptive reasoning `thinking` field, which has no beta header
- `role: "system"` entries carrying mid-conversation system messages
- The OAuth beta value required for subscription authentication
- Anything developers add via `ANTHROPIC_BETAS` or `CLAUDE_CODE_EXTRA_BODY`
- The beta value and `safeguards` field for auto mode's server-side classifier review, in sessions where that review stays on, such as when `/status` shows **Auto mode server** as `Enabled`